After polling a Claude Managed Agents session from TypeScript, the events sit one level down inside the returned object. If the awaited result of `client.beta.sessions.events.list` (a beta SDK method) is stored in a variable, the code reaches each event's `type` and `id` by looping over a property of that variable, and the property is named `data`.

```typescript
const result = await client.beta.sessions.events.list(session.id);
for (const event of result.data) {
  console.log(event.id, event.type);
}
```